Merger Model is a use of the Investment Banking plugin for Claude that runs accretion/dilution analysis on acquisitions. The plugin's marketplace listing gives one example prompt for it: "Run an accretion/dilution analysis for a $5B all-stock acquisition". That prompt specifies two things about the deal, namely its size of $5B and its all-stock structure.